`kyc-doc-parse` is a skill in KYC Screener, a plugin on the Claude marketplace. It takes an investor or client onboarding packet and parses it into structured KYC (know-your-customer) fields. Those fields cover five areas: identity, ownership, control, source of funds and document inventory. According to the plugin's listing, the skill is meant to be used as the first step of KYC screening.